Upsert is the term that the contact-research skill in the partner-built Common Room plugin (anthropics/knowledge-work-plugins) uses for how contacts are saved in Common Room. According to the skill, "Contacts upsert, so saving one that already exists updates it." The statement appears among the skill's saving rules, which also tell Claude to ask before every write and to show the fields and values.